A bootcamp instructor likes the idea of draggable maps of ideas but is unsure which subjects suit them. The concept-map template of the playground skill, in the Playground plugin of Anthropic's anthropics/claude-plugins-official repository, lists five example topics for such a playground, which is a self-contained interactive HTML file:

- Codebase architecture map: modules, data flow, state management
- Framework learning: how React hooks connect, Next.js data fetching layers
- System design: services, databases, queues, caches and how they relate
- Task decomposition: goals to sub-tasks with dependency arrows and knowledge tags
- API surface map: endpoints grouped by resource, shared middleware, auth layers

The template is intended for learning, exploration or mapping relationships. Her React unit matches framework learning, and her students' final project plans match task decomposition.